**Are specific details allowed in a general-purpose skill?**

**Q:** I heard that Agent Skills should teach general methods instead of one-off answers. So do I have to delete my report template and my notes on particular tools?

**A:** Keep them. The advice to favor procedures means that a skill should teach the agent how to approach a class of problems rather than what to produce for a single case. It doesn't ban specifics. Output format templates, constraints like "never output PII," and tool-specific instructions are all valuable in an Agent Skill.

The test applies to the *approach*, which should generalize even when individual details are specific. A method that works across many requests can still name the exact tool to use and the exact format to return.